DeepSearchQA and BrowseComp, two agentic search benchmarks, were reported under different settings in the Claude model card that was the latest on June 25, 2026, according to the Claude Cookbook published that day. DeepSearchQA was reported without compaction, the Messages API feature that summarizes long histories, because the model has a 1M-token context window and a 1M-budget task fits in one window. BrowseComp was reported with compaction at a 3M total budget.